**I'm thinking about trying the Idiolect plugin for Claude. I assume I have to paste in examples of my writing every time I want a draft?**

No. According to its Claude marketplace listing, Idiolect has you capture your voice once. You supply a few things that you have actually written, and Idiolect uses them to build a portable profile of how you write. The listing says that after this step, the drafts and rewrites that Idiolect returns come back sounding like you. Capturing a voice is among the features that Idiolect offers for free.